An operations analyst is asked to explain where the figures in an attribution report come from, and she wants to know which data Claude pulls for each part. The roi-attribution skill in the Common Room plugin names four tools.

`commonroom_get_catalog` is where the skill looks up the ids of objects such as Opportunity and Account. `commonroom_list_objects` returns CRM records. `commonroom_query_analytics` returns rep actions. `commonroom_list_action_logs` returns the workflow history for each contact, and it carries a condition: it is available only where contact actions are enabled.

The analyst can therefore trace deal outcomes to the CRM records and rep activity to the analytics queries. If her workspace doesn't have contact actions enabled, the per-contact workflow history from `commonroom_list_action_logs` is not available to her.